Create a custom `deploy` tool through the Claude Managed Agents (beta) API without choosing a permission, and it gets the default one, `always_allow`. That default explains why a short client can execute the tool right on `agent.custom_tool_use` with no further test. The shortcut has a firm limit: for a tool on any other permission, a program that ignores each call's permission outcome is the wrong client to use.